**Q: If I paste my draft into Claude for Legal's law student plugin, it'll just rewrite it into something better, won't it?**

Not with Legal Writing Critic. That agent, run as `/law-student:legal-writing`, gives structural feedback on a draft and never rewrites it, so the revision stays with you. A second agent in the `law-student` plugin holds back in a similar way. Socratic Drill Sergeant (`/law-student:socratic-drill`) asks a question, takes your answer and pushes back on it, but it does not give you the answer. Anthropic's Claude for Legal README sums that one up as "It asks, you answer, it pushes back." Both agents deliberately stop short of doing the student's work.